To narrow totalVI's RNA differential expression results to significant genes, the scvi-tools skill in Anthropic's Bio-Research plugin applies two conditions together. Its totalVI reference for CITE-seq data (RNA plus surface proteins) requires an absolute `lfc_mean` greater than 1, so values above 1 and below -1 both qualify, and it also requires a true value in the `is_de_fdr_0.05` column. Rows of the results `de_rna` that pass both tests form `de_sig`, whose length is printed.

```python
de_sig = de_rna[(de_rna['is_de_fdr_0.05']) & (abs(de_rna['lfc_mean']) > 1)]

print(f"Significant DE genes: {len(de_sig)}")
```